The tool-use flow of a Model Context Protocol (MCP) application with Claude has five steps. The MCP client in these steps is the component that application code uses to communicate with the MCP server.

1. The application uses the client to get the available tools.
2. Those tools are sent to Claude along with the user's question.
3. Claude decides which tool to use.
4. The application uses the client to execute that tool.
5. The result is returned to Claude, which then responds to the user.